Claude Meetings activity does not all fall under one product label in Claude Enterprise usage data. When Claude uses a member's connectors in a meeting, for example, the tokens count as the member's own usage. Part of the work done on the organization's behalf is labeled `claude_code`, and that includes work predating the point when the organization's reports started showing the dedicated label. That label, reserved for work run for the organization and not for a user account, is `claude_meetings`, a `product` value of the legacy `GET /v1/organizations/analytics/user_usage_report` endpoint, which needs a `read:analytics` key.